**Finding the Java builders whose key header changes**

Four backend builders in the Anthropic Java SDK behave as before on Claude API version `2026-10-21`. `AwsBackend`, `BedrockBackend`, and `BedrockMantleBackend` were sending `apiKey` as a bearer token already, and `FoundryBackend` continues with `x-api-key`. The switch to `Authorization: Bearer` applies elsewhere: to the `ANTHROPIC_API_KEY` variable, the `anthropic.apiKey` system property, and `apiKey` on the builders of `AnthropicBackend`, `AnthropicOkHttpClient`, and `AnthropicOkHttpClientAsync`.